So far, a grocery delivery startup has tested its prompt-screening rules against a file of hand-written examples. The developer wants to know how those rules treat what employees really type into Claude, without anyone being refused by a mistaken rule.

Inference hooks for Claude Enterprise organizations include **Shadow mode** for this stage. The AI security server receives whatever the organization chose to check and returns its verdicts, but a deny blocks nothing.

Sequence is the key detail. An Owner or Primary owner opens the Inference hooks page under **Data and privacy** in claude.ai, sets **Mode** under **Failure handling** to **Shadow mode**, and only afterwards turns on **Enforce verdicts**. With **Allow the request** or **Block the request** selected instead, turning on enforcement makes each deny block the request.